A team has a Google Cloud service account and wants Claude's requests to Google APIs to carry an access token. In the Claude Tag API (beta, limited to Claude Enterprise organizations), the team stores the account's JSON key file, as a string, in a Bundle credential, along with the OAuth scopes to request. Claude Tag then gets the token from Google and attaches it. The file's text goes in `key`, which is secret, the space-separated scopes go in `scope`, and the type that takes them is `gcp_service_account_key`:

```json
{
  "type": "gcp_service_account_key",
  "key": "<text of the JSON key file>",
  "scope": "https://www.googleapis.com/auth/devstorage.read_only"
}
```